Promptable and non-promptable are the two classifications that Claude Platform applies to offerings built on Claude. Anthropic publishes example products for each class, such as a coding assistant on the promptable side and a fraud check on the non-promptable side. Each example describes a typical version of that kind of product. A real product may work differently, so a developer classifies it by what its end customers, the people using the offering, can actually do. Small product decisions can change the answer.